**Is the benefit of Solve Intelligence purely speed, or does the work get better too?**

Customers of Solve Intelligence, the Claude-based patent AI product, reported improvements in quality alongside their efficiency gains. According to Anthropic's case study, drafting turns into a conversation with the assistant, and customers cited three results: better translations, fewer miscommunications and often stronger drafts. The reason given is that the assistant works from a much richer body of context. These are customer reports, and the claim about drafts is that they are often stronger, which is a narrower statement than saying that every draft improves.